**Lab exercise: inspect why a prompt produced its answer**

*Goal.* Use a thinking summary from Claude Opus 5.6 to debug a prompt, with the Claude Messages API and the Python SDK. Thinking is the reasoning Claude does ahead of its answer, and its text is hidden by default.

*Step 1.* Run this script. The `display` value `"summarized"` puts a readable summary in each thinking block, at no change in cost.

```python
import anthropic

client = anthropic.Anthropic()

prompt = (
    "Trains leave every 25 minutes starting at 06:10. "
    "Which is the first departure after 09:00?"
)

response = client.messages.create(
    model="claude-opus-5-6",
    max_tokens=16000,
    thinking={"type": "adaptive", "display": "summarized"},
    messages=[{"role": "user", "content": prompt}],
)

for block in response.content:
    match block.type:
        case "thinking":
            print(f"Thinking: {block.thinking}\n")
        case "text":
            print(f"Answer: {block.text}")
```

*Step 2.* Note how the loop chooses a field. A `"thinking"` block keeps its summary in `block.thinking`, while a `"text"` block keeps the answer in `block.text`. Compare the summary with what you meant the prompt to ask.

*Step 3.* If the answer is missing or cut off, check `max_tokens`. Long thinking can consume the whole limit before the answer begins. Either raise the limit or lower effort, the setting for how readily and deeply Claude thinks. Resumable Messages, a beta feature, let Claude carry the same reasoning into another request.

*Extension.* Summaries can also be shown in a stream. On Claude Opus 5.6 and Claude Sonnet 5.6, the summary arrives only once the reasoning has finished. For a brief status line during the thinking itself, use thinking titles.